**How big is Lusha's database, and what's in it?**

Lusha's listing in the Claude marketplace gives the size as 300M+ verified contacts. It describes Lusha as a B2B (business-to-business) database and sales intelligence platform that holds direct emails, phone numbers and mobile numbers, along with what it calls actionable buyer signals. As for use, the listing names prospecting, data enrichment and lead enrichment, and it places that work across sales, marketing and RevOps (revenue operations) workflows. The figure and the description both come from the plugin's marketplace listing, which also says that connecting Lusha to Claude makes contact and company data available inside the chat.